**What a restore gives up, and how long you can change your mind**

A database restore in self-hosted Claude Managed Agents replaces the deployment's database with a backup and starts the release that the backup came from. Operators need it when an upgrade is rolled back and the old release won't accept the migrated database. It also works with no release change, in which case "old release" and "new release" name the same release. Either way, whatever clients wrote after the backup started is thrown away.

Some of that loss can be limited, and timing matters. Files API outputs written after the backup disappear, and the time to download the needed ones is while the new release still runs. The `/workspace` files of sessions created since the backup survive only if you copy them. Turns that were unfinished run again, which can repeat their tool calls. Deployments that use workload authorization grants face one more risk: the restore can remove the grants' credentials, so the rollback rules for grants should be read before anything starts.

The load stage leaves the current data in place. After you stop clients and any workers that you started yourself, the backup goes into a second database, `<database>_restored`, so a failed load can't damage the current one. That new database is open to any PostgreSQL role, live session text included, until you repeat the current database's `CONNECT` restrictions and default privileges. Do that right after creating it.

On Docker Compose, the way back to the new release stays open until the swap, the step that gives the restored database the current database's name. Before the swap, run this in the old Compose directory:

```bash
docker compose down
```

Then run this in the new Compose directory:

```bash
docker compose up --build -d
```